**Q: I've built onboarding flows before and usually put every question on one screen. How is the interview in Anthropic's Small Business plugin supposed to work?**

It is meant to run as a conversation. The plugin's smb-onboard skill has five interview questions: what kind of business the owner runs, how many employees there are, the top headaches, which tools are used, and how often the owner wants check-ins. The skill tells Claude to ask one, receive the full answer, and then ask the next. Its gotchas file argues that five questions presented together feel like a form, so owners either skim-answer or drop off. According to the same file, conversational pacing produces richer answers and higher completion.